**Where the Work Happens in a Self-Hosted Sandbox**

An agent built on Claude Managed Agents involves two kinds of activity. The first is the agent loop, which handles orchestration, context management and error recovery. The second is tool execution, which takes place in a sandbox. Self-hosted sandboxes, which Anthropic announced in public beta on May 19, 2026, put these two activities in different places.

The agent loop does not move. It continues to run on Anthropic's infrastructure. Tool execution is the part that relocates, and it goes to an environment the customer has configured, either on infrastructure the customer controls or with a managed sandbox provider. As a result, code execution, sensitive files, packages, services and data are kept within the enterprise perimeter, under the enterprise's security and runtime controls.

Anthropic points to two consequences of this arrangement. The first concerns existing controls. Inside the customer's perimeter, Anthropic says, network policies, audit logging and security tooling are already in place, and files and repositories do not leave.

The second concerns compute. The customer decides resource sizing and chooses the runtime image. An agent assigned compute-heavy work, such as a long build or image generation, therefore gets the CPU, memory and capacity that the task calls for.

The term "self-hosted" describes the sandbox and not the whole agent. A company using the feature configures the environment in which tools run, while Anthropic continues to operate the loop that orchestrates the agent, manages its context and recovers from errors.